**Q: What's in the `details` field of Claude API organization invite errors?**

A: Each error documented for the Claude API's organization Invites resource carries a `details` object, and that object repeats the `error_code`. There is one details type per error:

| `error_code` | `details` type |
|---|---|
| `already_member` | `AlreadyMemberErrorDetails` |
| `cannot_invite_emails_with_unverified_domains` | `CannotInviteEmailsWithUnverifiedDomainsErrorDetails` |
| `email_domain_not_allowed` | `EmailDomainNotAllowedErrorDetails` |
| `invite_already_exists` | `InviteAlreadyExistsErrorDetails` |

For example, an `already_member` error has `details` of type `AlreadyMemberErrorDetails`, which holds `error_code: "already_member"`, the same value as the error itself. The type names follow the error codes, written in capitalized words with `ErrorDetails` appended. All four errors use HTTP status 400.